**Python SDK user. When someone clicks "refresh" in my app, how do I make Claude re-read the URL instead of getting a stored copy?**

Send the web fetch tool with `use_cache` turned off for that Messages API request. The tool type must be `web_fetch_20260309` or later:

```python
client = anthropic.Anthropic()

response = client.messages.create(
    model="claude-opus-5-6",
    max_tokens=4096,
    messages=[
        {
            "role": "user",
            "content": "Please analyze the content at https://example.com/article",
        }
    ],
    tools=[{"type": "web_fetch_20260309", "name": "web_fetch", "use_cache": False}],
)
```

In raw JSON, the same array reads `"tools": [{"type": "web_fetch_20260309", "name": "web_fetch", "use_cache": false}]`. A refresh click is an explicit request for fresh content, which is a good reason to skip the cache. Leave the default of `true` on ordinary requests, since uncached fetches take longer.